**How to connect Orla to Claude, and how to disconnect it**

Orla keeps the books for individuals and small businesses with money spread across banks, cards, cash, crypto wallets and exchanges, outgoing invoices and incoming bills. These steps cover linking it to Claude through its connector.

1. **Have an Orla account.** The service is at orla.finance, and a free account is enough to connect.

2. **Choose the reach on the consent screen.** Tick the spaces that the connection may see. The same screen shows the two hosts that were actually verified: where the request came from, and where your browser will be sent.

3. **Know the default for requisites.** Requisites are payment identifiers: card numbers, IBANs and wallet addresses. By default the connector returns them as a short tail like 4417, both in the field and inside free text. Orla's explanation is that everything an agent reads is passed to a model somebody else runs. The owner can turn full detail on for one grant, and is told on that screen exactly what doing so means.

4. **Use the tools.** Beyond its tools for listing and recording, the connector includes `orla_net_worth`, `orla_split_balances` and `orla_whoami`. It also has five risk tools: `orla_risk_alerts`, `orla_risk_case`, `orla_risk_check`, `orla_risk_counterparties` and `orla_risk_trace`.

5. **Revoke when you want to.** Open the Agents screen in Orla, where a connection can be revoked at any moment. While it exists, the connection takes no agent seat in your Orla plan.